**Code review: an `ask` list moved into Claude Code project settings**

The pull request copies this block from a developer's user settings into the repository's `.claude/settings.json`:

```json
{
  "sandbox": {
    "filesystem": {
      "ask": [
        "~/Notes",
        { "path": "~/Reports", "access": "write", "yesLasts": "session" }
      ]
    }
  }
}
```

**Comment 1, on intent.** `sandbox.filesystem.ask` requires Claude Code v2.1.354 or later. In user settings, this block stops sandboxed commands from accessing `~/Notes` and from writing to `~/Reports` until the user allows each path. The shape is valid, since entries may be path strings or objects with `path`. The `access: "write"` field limits the block to writes, and `yesLasts: "session"` takes away the option of saving the approval for later sessions.

**Comment 2, on the move.** Approval means something different in the new file. For an entry in user settings, managed settings or `--settings`, approving grants reads, plus writes as `allowWrite` would. For an entry in project or local settings, approving restores only the access commands would have without the entry. If the goal is to let commands write to `~/Reports` after approval, the block should stay in user settings.

**Comment 3, on the suggested `reason` field.** It shows text in the permission prompt, but project and local settings ignore it.

**Comment 4, on existing denials.** Anything covered by `denyRead` or `denyWrite` entries, or by `Read` and `Edit` deny rules, stays blocked after approval.

**Comment 5, on scripts.** In `claude -p` runs, listed paths are blocked with no permission prompt. The same holds for entries that come from the Enterprise Admin Console or parent settings.